The `config-guide` skill belongs to the claude-tag-troubleshoot plugin in the GitHub repository anthropics/claude-tag-plugins. It is a reference guide for configuring @Claude agents, where @Claude is the agent that responds when tagged in a connected chat surface. Its subjects are agents, agent scopes, identity profiles, presets, connections, rules, GitHub repositories and custom instructions. The skill also explains the inheritance model and configuration best practices.